**Any reason not to leave the web tools enabled "just in case"?**

My managed agent refactors C# files and never has to look anything up online. A teammate says more tools can't hurt.

**Answer.** Keep them off. In Claude Managed Agents (beta), web fetch and web search should be turned on only when the job needs the web, and a refactoring job like yours doesn't. Each tool gets its own entry in the agent toolset's `Configs` list in the C# SDK:

```csharp
using Anthropic.Models.Beta.Agents;

var toolset = new BetaManagedAgentsAgentToolset20260401Params
{
    Configs =
    [
        new BetaManagedAgentsWebFetchToolConfigParams { Enabled = false },
        new BetaManagedAgentsWebSearchToolConfigParams { Enabled = false },
    ],
};
```

Both entries are needed to disable both tools. Pass the result as `Tools = [toolset]` when you call `client.Beta.Agents.Create`.